**The `io.modelcontextprotocol.server.name` annotation**

`io.modelcontextprotocol.server.name` is the annotation that the MCP Registry checks to verify ownership of a Docker/OCI image, the package type declared with `"registryType": "oci"`. Its value must match the server name given in `server.json`. One way to set it is a `LABEL` instruction in the Dockerfile. The registry is in preview, and breaking changes or data resets may occur.

```dockerfile
LABEL io.modelcontextprotocol.server.name="io.github.username/kubernetes-manager-mcp"
```